"When a request needs dozens of sources read, start a workflow run that reads them in parallel and combines the findings." A sentence like this belongs in the `system` prompt of a Claude Managed Agents (beta) agent that delegates only to copies of itself through a `{"type": "self"}` roster. It is needed because that setup leaves dynamic workflows switched on. The sentence is dropped, with `workflows: {"type": "disabled"}`, only when a one-question-at-a-time agent delegates a question's reading to itself and the question does not span hundreds of documents.